**How to prepare a screenshot and execute a click with Claude's Computer Use API**

These steps follow Anthropic's guide of May 13, 2026, written for the Claude 4.6 family and Claude Opus 4.7.

1. **Check the real size of the capture.** Anthropic flags a common browser use issue on macOS: screenshots are often taken with a device pixel ratio of 2, so the image can have 2x the resolution of the screen coordinates.

2. **Downscale before sending.** The API shrinks images that exceed its internal size limits before the model sees them, which leaves the model clicking on a degraded picture while your harness expects the original resolution. Anthropic names this mismatch as the primary cause of inaccurate clicks at high resolutions. It consistently observed significant degradation above the limits, and it rates downscaling to fit as worth more than almost any other optimization. A safe default for most cases is 1280x720, which takes about 80% of the pixel budget, sits well within both the long-edge and total-pixel limits, is a standard resolution models saw in training, and suits both modern web UIs and legacy desktop applications.

3. **Declare the size you sent.** The model's coordinates come back in the space set by `display_width_px` and `display_height_px`, so these should match the resized image.

4. **Scale back before clicking.** Returned coordinates are in the display resolution and must be converted to the actual screen resolution:

```python
# Your screen is screen_w x screen_h
# You sent a screenshot resized to display_w x display_h
scale_x = screen_w / display_w
scale_y = screen_h / display_h

screen_x = int(api_returned_x * scale_x)
screen_y = int(api_returned_y * scale_y)
```

On a 2560x1440 screen with a 1280x720 screenshot, both factors are 2, and a returned point of (400, 300) becomes (800, 600).